**Q: Building a notification list for agent identity key changes on self-hosted Claude Managed Agents. We have workload authorization grants turned on. Who belongs on it?**

Start with the usual receivers, the MCP servers and gateways that check your agents' tokens against your published keys. Workload authorization grants add more. Each authorization server counts as a receiver, and so does the client registration for each `client_id` setting. That holds for a planned key change and for a leak. In a planned change, for example, your servers sign with the new key only after all of these have it. Add every authorization server's administrator to the list, and send them each key set that you publish.